From about an hour to most of a day is the possible length of a run, and larger sizes take more time. Checking the setup calls for `test`, with 3 trial cards (fact cards on key trials), 2 research questions and 1 model round. The default, `small`, has 8 cards, up to 8 questions and up to 2 rounds. Next, `medium` has 15 cards, up to 48 questions and up to 3 rounds, while `full` has 25 cards, up to 128 questions and up to 3 rounds. These four sizes belong to Anthropic's Clinical Trial Forecast skill.